**Getting IDs and the secret to a worker inside a session container**

Environment variables are enough to tell a self-hosted Claude Managed Agents worker which item to serve inside a per-session container. Forward the `ANTHROPIC_*` variables that carry the session, work and environment IDs, and put the per-session secret in `ANTHROPIC_WORK_SECRET`. Supplying the secret in code is the alternative, under the name `work_secret=` (Python), `workSecret` (TypeScript) or `WorkSecret` (Go). In TypeScript the call with variables forwarded is:

```typescript
new EnvironmentWorker({ client, workdir: "/workspace", signal: controller.signal }).handleItem()
```

The argument list is empty because the method, named `handle_item()` in Python, picks up those variables itself.